**I never set `allowed_callers`, so can I ignore it?**

*My understanding is that `code_execution_tool_result` blocks only matter if you configure `allowed_callers` yourself. I haven't touched it. I just use the current web search tool on the Claude API.*

That understanding misses a default. A `code_execution_tool_result` block holds code execution output, and it is possible whenever another tool in the request lists code execution in its `allowed_callers`. Web search versions from `web_search_20260209` onward have code execution in that list by default. A request with the declaration below can therefore get such blocks back, and your response handling should accept them:

```json
{ "type": "web_search_20260318", "name": "web_search" }
```